Priya recently joined a furniture retailer as its only analytics engineer. She spends half her day switching between a chat with Claude and the tools where her data transformation project lives, and she wants to explore and work on that project without leaving the conversation.

The dbt plugin in the Claude marketplace, at claude.com/marketplace/plugins/dbt, is built for this. Its tagline reads "Explore, query, and build with dbt projects," and its listing says it lets users discover, query, run and manage their dbt projects directly from Claude. Those four verbs cover Priya's routine: finding out what the project contains, asking questions of the data, running things and looking after the project over time.

To get it, she opens the dbt plugin's marketplace page and selects "Add to Claude."